A developer opens a failed eval transcript from a Claude-powered app and finds nothing wrong with the answer. In another case, the prompt asks for a short summary while the rubric awards credit for exhaustive detail. Neither failure will be cured by editing the app's content again, since the scoring is what needs correction. Fixing the grader, then re-grading all variants in place, is the response. `/claude-api hillclimb` groups both cases under the root-cause bucket called grader disagreement.